`@zoom/appssdk` is the SDK that connects a Zoom App's frontend to the Zoom client. A Zoom App is a web application running in Zoom's embedded browser, and the SDK acts as its bridge to the client's meeting, user and UI APIs. The architecture reference in the partner-built Zoom plugin (Anthropic's knowledge-work-plugins repository) shows the frontend importing the package as `zoomSdk` and then calling its methods:

```javascript
import zoomSdk from '@zoom/appssdk'
zoomSdk.config({...})
zoomSdk.getMeetingContext()
```